The Airwallex invoice `number` is assigned by Airwallex itself, takes the form `INV-XXXX-0002`, and matches nothing in the owner's ledger. The invoice-chase skill in Anthropic's Small Business plugin therefore matches Airwallex invoices another way. If the invoice was created with the ledger invoice number in `metadata`, that value is used. Otherwise the match is by customer plus amount plus due date, with `retrieve_billing_customer` called on `billing_customer_id` to get the name and email.